**Plugins and plugin marketplaces outside beta (Anthropic Java SDK 3.22.0)**

Plugins and plugin marketplaces gained support outside beta in Anthropic Java SDK 3.22.0, released 2026-12-14. The beta plugins methods and commands stopped sending the `ce-plugins-2026-09-01` beta header, which the API no longer needs. In the SDK libraries and the CLI, the beta method and command that write a plugin's installation setting were renamed from `set` to `update`, matching the name they have outside beta.